**`system: |` inside an `ant` heredoc**

`system: |` starts a multiline YAML value, which makes it a good fit for a system prompt passed to the `ant` CLI on stdin. A heredoc (inline text that the shell feeds to the command) can hold it next to the other fields of a Claude API agent, a beta resource:

```bash
ant beta:agents create <<'YAML'
name: Research Agent
model: claude-opus-5-6
system: |
  You are a research assistant. Cite sources for every claim.
tools:
  - type: agent_toolset_20260401
YAML
```

Quoting the delimiter turns off variable expansion within the body.